"We use Claude on Google Cloud" was all the handover note said about a library's book-recommendation service. The new maintainer needs to know whom to ask about how prompts are stored, and the note doesn't settle it, because Google Cloud offers Claude in two forms.

On Claude Models on Google Cloud (Anthropic managed), Anthropic is the data processor. The retention policy is the same as for the first-party Claude API, and zero data retention (ZDR) is available on request. ZDR means prompts and responses aren't stored at rest after the API response is returned, except where needed to comply with law or combat misuse.

On Claude Models on Google Cloud (Google managed), Google, as the cloud provider, is the data processor. The equivalent controls are found in that platform's own data retention and compliance policies.

The maintainer's first step is to find out which form the service calls.